The session-join pattern in the Zoom plugin's guide to the Zoom Video SDK for Linux connects a C++ application to a session. It creates the SDK object with `CreateZoomVideoSDKObj()`, registers a delegate (a class implementing `IZoomVideoSDKDelegate` to receive events) with `addListener`, fills in a `ZoomVideoSDKSessionContext`, and passes that context to `joinSession`. The call returns an `IZoomVideoSDKSession*`.

```cpp
IZoomVideoSDK* sdk = CreateZoomVideoSDKObj();
sdk->addListener(new MyDelegate());

ZoomVideoSDKSessionContext ctx;
ctx.sessionName = "my-session";
ctx.userName = "Linux Bot";
ctx.token = "jwt-token";

IZoomVideoSDKSession* session = sdk->joinSession(ctx);
```